To see every AI fluency behavior that the Anthropic Education Report cites, understand how each one appears in practice, and pick up concrete tactics for everyday work, a learner can turn to one quick-reference tutorial on Claude Academy. Its title is "The 4 Ds of AI Fluency — Behavioral Indicators", where the 4 Ds are Delegation, Description, Discernment, and Diligence.